One tester of an unreleased ski-rental chat assistant forwarded the connect link to a colleague at a neighboring shop. The colleague was turned away at the approval page, went back to the assistant, and the developer saw `access_denied` arrive.

This is how Linked billing behaves before an app is live. Linked billing is the Claude Platform feature, in beta on the Claude API, that lets customers link their organizations to an app and be charged by Anthropic for requests billed to them. Until the app is live, only people on its **Test users** list can link. The approval page refuses anyone else, and the app receives `access_denied` if that person returns to it. To let the colleague in, add the email address of their Claude account to the list on the app's **Settings** tab in the Claude Console.